**Overheard while pairing: Sorbet and the Anthropic Ruby SDK**

Two developers are adding a Claude API call to a codebase checked with Sorbet, a type checker for Ruby.

**Priya:** The hash version runs. Why change it?

**Tom:** Hashes are accepted, but they aren't typesafe. The gem ships comprehensive RBI definitions, Sorbet's type files, so we can use its classes:

```ruby
anthropic = Anthropic::Client.new
message = anthropic.messages.create(
  max_tokens: 1024,
  messages: [Anthropic::MessageParam.new(role: "user", content: "Hello, Claude")],
  model: Anthropic::Model::CLAUDE_OPUS_5_6,
  service_tier: Anthropic::MessageCreateParams::ServiceTier::AUTO
)
```

We could also build a whole `Anthropic::MessageCreateParams` object and splat it with `anthropic.messages.create(**params)`.

**Priya:** Is `AUTO` a `T::Enum` value?

**Tom:** No. The library has no dependency on `sorbet-runtime`, so it can't offer those. It's a "tagged symbol", always a primitive when the program runs. `puts` on it outputs the value of `:auto`, and `T.reveal_type` reports `T.all(Anthropic::MessageCreateParams::ServiceTier, Symbol)`.

**Priya:** Then I could write `service_tier: :auto` and `model: :"claude-opus-5-6"`.

**Tom:** You could. Enum parameters have a "relaxed" type that takes the constant or its literal value. The constants keep the tagged type information, which is our reason to prefer them here.

**Priya:** Last one. What if the response holds a field that the SDK doesn't know about?

**Tom:** Brackets reach it: `message[:my_undocumented_property]`. The `obj[:prop]` syntax covers every field, known or unknown. Pattern matching such as `obj => {prop: prop}` destructures known fields. Both come from `Anthropic::Internal::Type::BaseModel`, the parent of all parameter and response objects.